Claude Haiku 5.5 is a current Claude model, and it does not accept assistant-message prefill, meaning a Claude API request whose last message is an assistant message for Claude to continue. It differs here from the legacy Claude Haiku 4.5, which does accept prefill. Continuation code that prefills a cut-off response and runs on `claude-haiku-4-5` returns a 400 error once it is pointed at Claude Haiku 5.5. To continue a truncated response on Claude Haiku 5.5, send a new user turn such as "Continue exactly where you left off."